A comic-book reseller has 3,000 issues to describe, and each request repeats a long condition-grading handbook before the issue's details. Submitting everything at once leaves reuse of the handbook to chance.

On Claude Platform, the fit is the Message Batches API (asynchronous bulk processing) with the 1-hour prompt cache, which stores a shared prompt prefix for later requests to read. The most cost-effective sequence is:

1. Gather the message requests that share the handbook prefix.
2. Send a batch holding one request only, with that prefix and a 1-hour cache block. This writes the handbook to the 1-hour cache.
3. Submit the remaining requests as soon as that batch completes.

Step 3 depends on the reseller's code monitoring the first job, since that is how it learns of completion. Even then, batch cache hits remain best-effort, because requests can run concurrently and in any order.